**Replacing a chain of single-purpose tools**

Elias supports a city parks department whose planning studies arrive as PDFs. Over time he has stitched together one tool for the words, another for the tables and a manual step for the charts. Staff ask for different things each week: a short overview, a comparison of figures, or one particular passage.

Claude, called through the Claude API, can cover all of those requests. It understands a PDF's text, its embedded images and charts, its tables and their data relationships, and its structure and formatting. That range makes it essentially a one-stop solution for getting information out of PDFs, whether the need is a summary, data analysis or specific content extraction.

Elias sends each study as a base64-encoded content block with type `"document"` and media type `"application/pdf"`. Only the text block after it changes from request to request, for example `{"type": "text", "text": "Summarize the document in one sentence"}`.